Test runs for a warehouse app that turns orders into picking instructions with Claude land in a folder layout the team invented last year. The developer wants a readable comparison of prompt versions and assumes she must either reorganize every folder or write her own HTML page.

The hillclimb eval report tooling for the Claude API splits this job into two parts. An adapter reads the run directory, whatever it looks like, and a renderer produces `report.html`. In the hillclimb state schema (v2), these two parts communicate through exactly one file, `state.json`.

For the warehouse team, the folder layout is therefore the adapter's concern. She can leave the folders as they are, have an adapter translate them into a `state.json` that follows the v2 schema, and let the renderer build `report.html` from that file.